To send a quick curl request to `claude-opus-5-6` using an existing `ant` CLI login, substitute the profile's bare token into the bearer header:

```sh
curl https://api.anthropic.com/v1/messages \
  -H "Authorization: Bearer $(ant auth print-credentials --access-token)" \
  -H "anthropic-version: 2026-10-21" \
  -H "content-type: application/json" \
  -d '{"model": "claude-opus-5-6", "max_tokens": 1024, "messages": [{"role": "user", "content": "Name three rivers."}]}'
```

The value comes from the named profile or the active one, even in a shell where `ANTHROPIC_API_KEY` is exported. The piece that supplies it to the Claude API call is `ant auth print-credentials --access-token`.